In the Anthropic Python SDK, `client.organization.users.list()` calls `GET /v1/organizations/users`, the Claude Admin API's member list for a Claude Enterprise (claude.ai) organization. Results are ordered by when each member was added, with the most recent additions at the top. The Enterprise Admin API key behind the call needs `read:members`, the scope (permission on the key) for member and invite `GET` requests. The SDK reads that key from the `ANTHROPIC_API_KEY` environment variable.

```python
import anthropic

client = anthropic.Anthropic()

users = client.organization.users.list(limit=20)

for user in users:
    print(f"{user.id}: {user.email} ({user.role})")
```